# What "zero restricted drawings" really measures

Every month a shipyard's developer sends management a line reading "restricted hull drawings uploaded to Claude: 0". The number comes from the yard's AI security server, the HTTPS service that Inference hooks calls for Claude Enterprise organizations. With file checks (beta) on, each file frame includes `sensitivity_labels`, and the server counts Microsoft Purview (MIP) labels that match the restricted one.

That line claims too much. `sensitivity_labels` reports what the file says about itself. A MIP label is only text inside the file, so anyone who can edit a drawing can change the label or remove it before uploading. A relabeled drawing arrives with its new label, and the count misses it.

An accurate heading is "uploads that carried the restricted label". To judge the drawing itself, the server needs the bytes in `content`, which require an Owner to turn on **Send file content**.